To switch Claude on in Slack channel `C0456EFGH` of workspace `T0123ABCD` and ask it for short replies, send Slack's two identifiers and the settings in one curl request, with the API key as a bearer token:

```bash
curl https://api.anthropic.com/v1/organizations/claude_tag/slack_channels \
    -H 'Content-Type: application/json' \
    -H 'anthropic-version: 2026-10-21' \
    -H 'anthropic-beta: experimental-claude-tag-2026-10-21' \
    -H "Authorization: Bearer $ANTHROPIC_API_KEY" \
    -d '{"slack": {"channel_id": "C0456EFGH", "workspace_id": "T0123ABCD"}, "settings": {"enabled": true, "instructions": "Keep replies short."}}'
```

The workspace has to be one the organization owns. This POST goes to Set Up Slack Channel, a beta method of the Claude Tag API.